Once Claude has drafted a standards guide and project instructions for reviewing non-disclosure agreements (NDAs), each piece goes to a different place. The guide belongs in Project knowledge, while the instructions are pasted into the custom instructions field. A standard mutual NDA template can be added too as a comparison reference, but that step is optional. Both locations are part of a newly created Claude Project, which then serves as the NDA review Project.